The `ai-readiness` slash command belongs to the private-equity vertical plugin in Anthropic's GitHub repository anthropics/financial-services. In that repository, a vertical plugin is a bundle of skills, slash commands and data connectors for one financial-services vertical. The command is defined in `plugins/vertical-plugins/private-equity/commands/ai-readiness.md`, and the file's front matter states its purpose in one line:

```yaml
description: Scan the portfolio for the highest-leverage AI opportunities
```

The portfolio in question is a set of portfolio companies, which the command examines for AI leverage.